**Q: Checking before I install: the Wingspan plugin for Claude ships with its own connector, and that connector talks to api.wingspan.app. Correct?**

Correct on both points. The plugin's listing in the Claude marketplace shows a connector named Wingspan among the things included, and describes it as connecting to api.wingspan.app. The connector is one part of a plugin that lets you ask Claude about the contractors you pay through Wingspan, what you owe them and what is holding up a payment. To see which account that connection uses, run the plugin's `connect` component, which checks the Wingspan connection and reports who it is signed in as.